**Ultracode before Claude Code v2.1.284**

Ultracode, the Claude Code setting under which Claude orchestrates dynamic workflows for substantive tasks, was tied to `xhigh` effort before v2.1.284. Turning it on set the session to `xhigh`. Picking another effort level turned it off. An effort cap below `xhigh` made it unavailable. Keeping ultracode on at levels other than `xhigh` requires Claude Code v2.1.284 or later.